While chasing an odd result, Lena wants the contents of her Claude Code sessions exported so she can study them. She adds the tracing variables to `.claude/settings.local.json`, reasoning that this file is her own, and nothing is exported.

Claude Code treats local settings like project settings (`.claude/settings.json`) here. The `env` block of either file can't set variables that export session content, because a checked-out repository shouldn't control them. Three variables fall in this group: `OTEL_LOG_RAW_API_BODIES`, and the detailed beta tracing pair `ENABLE_BETA_TRACING_DETAILED` and `BETA_TRACING_ENDPOINT`. Claude Code drops them and logs a warning that `claude --debug` displays.

Lena moves the variables to the `env` block of her user settings, `~/.claude/settings.json`, or exports them in her shell before launching `claude`. An administrator can set them in managed settings. Before v2.1.251, project and local settings could still set these three.